After a trade show, the maker of a kiosk quiz game wants to retire the separate project area created for the demo. He also has to hook up an encryption key for the main product, and he would prefer clicking to scripting for two rare tasks.

Neither task needs Admin API code on Claude Platform on AWS. The project area is a workspace, and workspaces can be created, updated or archived in the AWS Console. The Claude Console offers the same three operations, provided the user holds the Admin role. Encryption keys can be registered and attached in the Claude Console.

Should he automate later, the API equivalents include `POST /v1/organizations/workspaces/{id}/archive` (IAM action `ArchiveWorkspace`) and `POST /v1/organizations/external_keys` (IAM action `RegisterKey`).